A security architect at a logistics firm is reviewing an agent that reads supplier web pages. She worries that a page could hide instructions, the agent could obey them, and company data could leave the building. That attack is prompt injection. In "Zero risk isn't the job: a CISO's guide to agentic AI," Anthropic Deputy CISO Jason Clinton calls egress allowlisting the strongest control against it.

The requirement has two parts. All traffic leaving the agent's execution environment should pass through a proxy that the environment cannot reconfigure or bypass, and only destinations the organization chose should be reachable. Clinton reasons that an attacker who compromises an agent through something it read still has to get the data out. When outbound requests can only reach chosen domains, there is nowhere attacker-controlled to send anything.